**Q:** Ran `claude --print` by itself. Got an error about input. What does it want?

**A:** It wants a prompt. Claude Code's `--print` mode takes its input in one of two ways: through stdin (the standard input stream, such as piped text) or as a prompt argument on the command line. With neither one, it fails with `Input must be provided either through stdin or as a prompt argument when using --print`. Either of these forms supplies the input:

```
claude --print "Summarize this project"
echo "Summarize this project" | claude --print
```

If you see the error in a script, check that the prompt argument or the pipe actually reaches the `claude` command.